**Decision guide: which diagnostic skill to use in Atlan's AEO Skills plugin**

Atlan's Claude marketplace plugin "AEO Skills: AI Visibility Audit and Reports" has three skills that each examine a different side of a site's presence in AI search. AEO stands for answer engine optimization and GEO for generative engine optimization. The descriptions below follow the plugin's listing.

**If the question is about access by crawlers, use `ai-crawler-check`.** This skill looks at the site's robots.txt file and works out which AI crawlers it allows, such as GPTBot, ClaudeBot and PerplexityBot. It also gives the lines to change. It suits a user who asks if AI can see or crawl their pages.

**If the question is about a single page, use `aeo-audit`.** The skill audits one page of the user's own site. It reports whether AI search can reach and read that page, whether the page answers its question, and what to improve. A request for an AEO, GEO or AI SEO audit belongs here.

**If the question is about citations, use `ai-citation-tracker`.** It tracks whether ChatGPT, Claude, Perplexity, Gemini and AI Overviews cite the user's site or name the user's brand, and it shows who they cite instead. The listing gives "are my pages cited in AI search" as a matching request.

**If the goal is to have content drafted or posted, this plugin does not fit.** It serves AEO, GEO and AI SEO work by reporting and advising, and it neither writes nor publishes content.